**How do I tell if Claude Code can write to my macOS Keychain?**

Run this in the same shell you run Claude Code from:

```bash
claude doctor
```

Look for a warning that starts with `macOS Keychain is not writable`. Your next move depends on the report:

- **The warning's fix says `Unlocking the Keychain won't help`:** follow that fix. If the shell is sandboxed, start these steps over outside the sandbox to move your login back into the Keychain.
- **The warning shows another fix:** unlock the login Keychain next.
- **No such warning:** you can go straight to `/logout` and a fresh login to store the login in the Keychain. Logging out also removes saved MCP server logins and plugin secrets.